`action.type` is the request body field that selects what `POST /v1/user_profiles/{id}/action_urls` creates. Setting it to `enroll_end_user`, with an existing user profile's ID in the path, produces an enrollment link that takes the end customer to Anthropic's Verification Portal. In the Python SDK:

```python
client = anthropic.Anthropic()

action_url = client.user_profiles.action_urls.create(
    "uprof_011CZkZCu8hGbp5mYRQgUmz9",
    action={"type": "enroll_end_user"},
)

print(action_url.url)
```

The link is in `action_url.url`. This endpoint isn't available on Microsoft Foundry, and Claude Platform on AWS uses `POST /v1/user_profiles/{id}/enrollment_url` instead.